**HTTP 503 without an error code in customer-owned storage setup**

A 503 that has no `error.details.error_code` can come from two Claude Admin API requests: activating an External Storage (Anthropic's record of your bucket) and attaching the bucket to a workspace. In both, it reports that Anthropic couldn't run its check. Wait a few minutes and send the request again. Should the 503 persist, contact your Anthropic account team. Both requests are part of customer-owned storage in Enterprise Frontier Safeguards, a beta feature.